**Adding an instruction while Claude is still working**

An office manager has Cowork in Claude Desktop sorting vendor invoices when he remembers that a summary table should follow. He looks for the separate button he used to press to line up a message, and after an update it is gone.

Nothing was lost. Claude Desktop v1.21459.0 (2026-07-14) changed the Cowork composer, the box where messages are typed, to keep the standard Send button while a response is running. The button appears when you type. Sending in the middle of a response queues the message, which replaced the separate Queue button shown before. So he types "Afterward, make a summary table by vendor", sees Send appear, and presses it. His message is queued while the invoice response continues to run.